The `unavailable` result describes the diagnosis and not the request. When Claude API cache diagnostics returns it as the `cache_miss_reason` type, the request was processed normally; only the diagnostic information was missing. One case is a very long conversation in which the divergence lies beyond the comparison horizon. If `unavailable` keeps appearing, apply the manual troubleshooting checks for prompt caching.

```json
"diagnostics": {"cache_miss_reason": {"type": "unavailable"}}
```